**OperationOutcome in the fhir-developer skill**

OperationOutcome is the FHIR resource that the fhir-developer skill, in Anthropic's Claude for Healthcare plugin, prescribes for all error responses. It sets `"resourceType": "OperationOutcome"` and holds an `issue` array, where each entry has a `severity`, a `code` and a `diagnostics` message. The skill's quick reference example reports a missing patient with severity `error` and code `not-found`:

```json
{
  "resourceType": "OperationOutcome",
  "issue": [{"severity": "error", "code": "not-found", "diagnostics": "Patient/123 not found"}]
}
```